`created_by`, `updated_by` and `directory_connector` are nested objects in the example response of the Claude API's Get Connector endpoint. The first two have `"type": "user_actor"` along with `email_address`, `name` and `user_id`. The third has `"type": "directory_connector"` along with `id`, `description`, `directory_url`, `name` and `url`.

```json
"created_by": {
  "email_address": "email_address",
  "name": "name",
  "type": "user_actor",
  "user_id": "user_id"
}
```

Get Connector is in the beta Connectors API, available only to Claude Enterprise organizations, not to Claude Platform (Claude Console) organizations or those with HIPAA readiness enabled.